`sshHostSandboxUnavailable`, the Claude Desktop key that refuses or warns about SSH Code sessions on hosts where the policy's sandbox can't start, belongs in a place that depends on how configuration is delivered. If a bootstrap server or the Enterprise Admin Console delivers it, set the key there, since Claude Desktop drops a device management profile's value. Otherwise, add it to a profile holding the whole configuration, because a profile that sets the key replaces the local configuration. A device's first profile also changes other behaviors.